To learn the geography of a user's intellectual property practice, Claude asks about trademark registrations, granted patents and places of enforcement together in a single batch, narrowing to just the relevant subquestion when the user works in only one area. That step takes an estimated 1-2 minutes and is the second part of the setup interview that writes the practice profile for the ip-legal plugin in anthropics/claude-for-legal. The cold-start-interview skill names it "Jurisdiction footprint."